To receive 720p raw video along with raw audio, a Zoom bot can use a renderer and an audio helper, as the Meeting SDK Bot (Linux) guide in the partner-built Zoom plugin shows. The two objects are declared as members:

```cpp
IZoomSDKAudioRawDataHelper* audioHelper = nullptr;
IZoomSDKRenderer* videoRenderer = nullptr;
```

The helper is obtained from `GetAudioRawdataHelper()` and receives `subscribe(&audioDelegate, true)`. The renderer is built with `createRenderer(&videoRenderer, &videoDelegate)`, given `setRawDataResolution(ZoomSDKResolution_720P)`, and then `subscribe(activeUserId, RAW_DATA_TYPE_VIDEO)`. These steps belong to the guide's `RecordingSession::start()` sample.